A `Deny` statement on `Get*` and `List*` does not shut a principal out of the Safety Cases API on Claude Platform on AWS, and an `Allow` on those wildcards does not let one in. This API serves teams reviewing messages that automated safety monitoring flagged. Its IAM actions fall outside both patterns: `RevealAccountComplianceReviewCases`, `RevealAccountComplianceReviewNotices`, `RevealAccountComplianceReviewItem`, and `RespondToAccountComplianceReviewCase`. Among managed policies, the only one that carries them is `AnthropicFullAccess`.